To turn declared document sources and uploaded files into a set of dated events, with duplicates removed and each event tagged for its significance under the matter theory, the Litigation Legal plugin for Claude includes a dedicated item. It is called chronology, and it can either build the chronology or update one that already exists.